**Email: why `safeguards-data/` appears in the role policies**

Hi Priya,

You spotted prefixes such as `safeguards-data/slab/` in the setup for our Enterprise Frontier Safeguards (EFS) bucket and asked whether they're a mistake. They belong there. EFS is in beta, and its customer-owned storage keeps Sealed Safety Data in our own Amazon S3 bucket, which Anthropic reaches through IAM roles.

For five roles (`ingest`, `read`, `maintenance`, `media-erasure` and `verify`), each permission on a prefix also applies to that prefix under `safeguards-data/`. The lifecycle rules and the bucket policy cover those paths too. Keep that in mind as you read what four of the five do.

- **`ingest`** puts Sealed Safety Data under `slab/` and `media/`. On our KMS key it has `kms:GenerateDataKey` and `kms:Decrypt`.
- **`read`** fetches and lists under `slab/`, `media/` and `slab-manifest/`, with `kms:Decrypt` as its only key permission.
- **`maintenance`** reads, writes and adds delete markers to objects in those three prefixes, but never removes an object version. It lists them plus `inventory/`, reads the inventory reports and the bucket's configuration, and can list unfinished multipart uploads anywhere in the bucket. Its key permissions match those of `ingest`.
- **`verify`** writes, reads and deletes test objects and their versions under `verify/`, and lists object versions there. Like `maintenance`, it reads the bucket's configuration and lists `inventory/`, where it can read the inventory report manifests. It has `kms:GenerateDataKey`, `kms:Decrypt` and `kms:DescribeKey`.

So `ingest` can write to `safeguards-data/media/` just as it writes to `media/`, and `read` can list `safeguards-data/slab-manifest/`.

Thanks,
Tom